**Q: I've continued truncated outputs for ages by putting the partial text in a final assistant turn. I just moved from Claude Haiku 4.5 to Claude Haiku 5.5 and now I get a 400. Is that a Haiku bug? Should I try Sonnet or Opus?**

It isn't a bug, and switching won't help. Every current Claude model returns a 400 error for an API request whose last message has the assistant role. That covers Claude Opus 5.5, Claude Sonnet 5.5, Claude Fable 5.1 and Claude Haiku 5.5. The technique you describe, called assistant prefill, is accepted only on the legacy Claude Haiku 4.5 (`claude-haiku-4-5`). With any of the current models, ask for the remainder in a new user turn instead, for example "Continue exactly where you left off."